An identity administrator at a regional bank has generated a client ID and secret for Claude, as he does for every new integration, and he can't work out where Claude would use them.

A Claude Tag authorization server connection doesn't use them. When Claude exchanges its short-lived identity token at the token endpoint, it sends no `client_id` or `client_secret`. He should instead register one client for Anthropic's issuer, `https://identity.anthropic.com/agents`, that accepts the JWT bearer grant without client authentication. What keeps other organizations out is the subject check, in which his server confirms that every identity token belongs to his organization.

Two transport limits also apply. The request doesn't follow redirects, so the token endpoint address has to answer directly. The whole exchange must also complete within about 10 seconds.